**Q: Okay, the SRE breakout from agent-sdk-workshop is running and I'm staring at it. What should I actually type to put it through its paces?**

Begin with the default test prompt of the SRE agent breakout in Anthropic's `agent-sdk-workshop`:

```text
checkout is alerting on error rate, investigate
```

Three more prompts are suggested:

- "Is there a runbook for this? Walk me through it."
- "Has something like this happened before?"
- "What would you do if the rollback doesn't fix it?"

The first of these relates to the mock runbooks, including RB-001. The second relates to the mock past post-mortems. The third asks the agent to think beyond the rollback recommendation that the checkout incident is built to lead to.